Microsoft Foundry appears twice among the platforms for the browser and computer use SDK toolsets, the beta Python and TypeScript classes that let Claude work in a browser or on a desktop. Hosted on Anthropic, Foundry supports the same 14 models as the Claude API. Hosted on Azure, it supports seven: Claude Opus 5.5, Claude Opus 5, Claude Opus 4.8, Claude Sonnet 5.6, Claude Sonnet 5.5, Claude Sonnet 5 and Claude Haiku 5.5.